**`advisor_redacted_result`**

`advisor_redacted_result` is the content type for encrypted advice in the Claude API's beta advisor tool, where the request's model consults an advisor model. It is the `content` of an `advisor_tool_result` block and has the fields `encrypted_content` and `stop_reason`. These advisors return it: Claude Opus 5.6, Claude Opus 5.5, Claude Opus 5, Claude Fable 5.2, Claude Mythos 5.2, Claude Fable 5.1, Claude Mythos 5.1, Claude Fable 5, Claude Mythos 5, Claude Sonnet 5.6, Claude Sonnet 5.5 and Claude Haiku 5.5. In Python:

```python
for block in response.content:
    if block.type == "advisor_tool_result" and block.content.type == "advisor_redacted_result":
        print(block.content.stop_reason)
```